A startup building a live customer support assistant on Claude has several Azure vaults in different regions. It must pick one to hold its own encryption key and wants as little added delay as possible.

For customer-managed encryption keys (CMEK) with Azure Key Vault, a vault in `northcentralus` or `eastus2` gives the lowest latency. After choosing, the first action is to check the vault with `az keyvault show` in the Azure CLI or Cloud Shell. This narrowed query returns two values to save:

```bash
az keyvault show --name <your-vault-name> \
  --query "{uri:properties.vaultUri, tenantId:properties.tenantId}"
```

Copy `uri`, the vault URI from `properties.vaultUri`, and `tenantId`, the tenant ID from `properties.tenantId`. Whoever adds the key in Claude later needs both, along with the key name.